**Q: What's a clean Python way to cut the last word from a partial Claude reply without losing a line break that came before it?**

Split once from the right, and record the whitespace separately. Here `partial` is the text that arrived before the Messages API stream was interrupted, and the code sits in the `except` block that caught the interruption:

```python
parts = partial.rsplit(maxsplit=1)
if len(parts) < 2:
    raise

saved, last = parts
gap = partial.rstrip()[len(saved) : -len(last)]
```

`saved` is the text minus its last word, and `gap` is the space or line break that preceded the removed word, ready to be restored at join time. When `len(parts) < 2`, one word or less arrived, so there is nothing to resume and the bare `raise` re-raises the error. The resume request that follows is for text only, on Claude 4.6 and later models.